"Your Claude admin has disabled sending direct messages to Claude." is what Claude Tag says in a Slack group DM when an admin has turned off direct messages. That setting covers group DMs too, so Claude can't answer the mention. There are two ways forward: make the request in a channel, or ask the admin about turning direct messages on.